Anthropic's guide "The AI investment firm" names two things that private-markets teams ask of Claude. One is to get them up to speed on a new investment. The other is to track portfolio performance. The guide mentions both under "Researching the team's archives," one of its four main front-office use cases for research and diligence.